**`cmek_key_disabled` and `sandbox_egress_restricted`**

`cmek_key_disabled` and `sandbox_egress_restricted` are two error codes that the Admin API's Approve Connector Request endpoint (`POST /v1/organizations/connector_requests/{directory_connector_id}/approve`) can return. The first comes with HTTP status 400 and the second with HTTP status 403. Each appears in the response body as the value of `error.details.error_code`. The endpoint enables a directory connector and approves the members waiting on it. It is part of the Connectors API, which is in beta for Claude Enterprise organizations and is not available to Claude Console organizations or organizations with HIPAA readiness enabled.